Session thread support in Claude Managed Agents, where each agent of a multiagent session works in a thread of its own, has beta status on every model. Requests need the beta header `managed-agents-2026-04-01`. In the Managed Agents API the feature is always on. It is available in beta on four platforms: the Claude API, Amazon Bedrock, Claude Platform on AWS, and Claude Models on Google Cloud (Anthropic managed).